A port to a new language is finished when its behavior matches the original. To check that, Anthropic shards the files that have already been translated, compiled and smoke tested, then runs the test suite over them. Failed tests go to "fixer agents," which study them against the original code and the port, and their fixes are examined by adversarial reviewers. This behavior comparison is step 6, the final step in Anthropic's six-step process for code migrations with Claude Code.